**I want Claude Tag to SSH into a server and query our database over its native port. SSH fails and the database times out. Which connection should my admin add?**

Neither can be added as a connection. Agent Proxy, the proxy that Claude Tag's requests have to cross, carries HTTP and HTTPS only. A protocol that isn't HTTP, such as SSH or a database's native wire protocol, can't cross it to any host. That explains both symptoms: Claude reporting that it can't reach a host over SSH, and the database's native protocol timing out.

Check whether the service exposes an HTTP API. If it does, ask your admin to add a connection for that API instead.